**Where a Claude Code plugin's configuration answers are saved**

After you complete the configuration dialog that a Claude Code plugin presents through `userConfig`, your ordinary, non-sensitive answers have to be kept somewhere. Claude Code saves them for you in your user settings (`~/.claude/settings.json`), grouped under each plugin's ID. Filling in the dialog is enough, and no manual editing of the file is required. If you open the file to look for those saved values, the key that contains them is `pluginConfigs`.